**Q: A colleague told me RAG is always the right way to give Claude documents. Should I just default to it?**

No, it depends on your use case. Retrieval Augmented Generation (RAG), which splits documents into chunks and sends Claude only the chunks relevant to each question, shines when you work with large document collections and need precise, contextual answers. In that situation its advantages are significant: it scales to very large documents, handles multiple documents, and produces smaller prompts that cost less and run faster.

RAG also requires more upfront engineering work than simply including entire documents in prompts, since you need preprocessing, a search mechanism and a way to select chunks. Before adopting it, evaluate whether those benefits outweigh the additional complexity for your specific application.